The Foundry portal, at https://ai.azure.com/, is one of the things a developer must be able to access before provisioning Claude in Microsoft Foundry. Two more requirements accompany it. The first is an active Azure subscription. The second is an Azure role-based access control (RBAC) role for the Foundry resource that the developer creates, where **Foundry User** and **Cognitive Services User** are examples of roles that fit.